# Porting notes: moving a Claude Tag credential delete from Python to another SDK

A team that prototypes in Python and ships in Java, PHP, C# or Go needs to carry over both a field name and several behaviors. The operation here removes a credential (a stored secret for an outside service) from a Claude Tag Bundle. It belongs to the Claude Tag API, a beta for Claude Enterprise organizations only.

The Python prototype passes the credential ID and the Bundle ID, then prints the confirmation:

```python
import anthropic

client = anthropic.Anthropic()

deleted = client.beta.organization.claude_tag.bundles.credentials.delete(
    "apc_01SvpyRQK3nN6eH9uhRA7n1q",
    bundle_id="capp_011CZkZjLP1cWxj5EtMmdgbq",
)

print(deleted.bundle_credential_id)
```

## What changes by language

The response field that carries the deleted credential's ID is spelled differently:

| Language | Field |
| --- | --- |
| Python | `bundle_credential_id` |
| Java | `bundleCredentialId` |
| PHP | `bundleCredentialID` |
| C# | `BundleCredentialID` |
| Go | `BundleCredentialID` |

Java and PHP differ only in the case of the last letter, which is easy to miss when copying between them.

## What stays the same

- **Timing.** Claude loses the access that the credential provided within about a minute of the delete.
- **Permanence.** The delete can't be reversed. If a port is tested against a credential that is still needed, recreating it takes your own copy of the secret.
- **Read-only credentials.** The API can't delete these in any language. An admin removes them in claude.ai.
- **Bundles outside the API's reach.** Some Bundles change only in claude.ai, including the one that an on-call setup attaches.
- **Restricted organizations.** Organizations with restricted changes, including those that store data outside the US, can't add or update credentials. This matters if the ported tool also adds credentials or rotates secrets.